Ingrid, a security engineer, reviews a teammate's setup for running Claude Code unattended inside the sandbox runtime (`@anthropic-ai/sandbox-runtime`, a beta research preview). The write grants cover the project directory, `~/.claude`, and `~/.claude.json`, and the teammate believes nothing can outlast the session.

Something can. The runtime blocks a few high-risk paths on its own, such as `.mcp.json` and `.claude/commands` at the project root, but those grants still include other locations Claude Code reads configuration from. A sandboxed session able to write there can leave behind hooks, permission rules, or MCP servers, and those run unsandboxed the next time someone launches Claude Code.

Ingrid's fix is to list those configuration paths under `denyWrite` in the runtime's settings. Since `denyWrite` takes precedence over `allowWrite`, the denial holds even inside a granted directory.